The Learning Commons connector is a connection that ships with Claude for Teachers, Anthropic's offering for verified US K-12 educators. It supplies Claude with three kinds of material: the academic standards of all 50 US states, the prerequisite skills that sit beneath those standards, and curriculum context. An educator working in any state therefore has that state's standards available to Claude through this connector.